An admin who already has a credential for onboarding calls should set it aside when connecting the bucket or creating the EFS workspace by API. While preparing to offer Enterprise Frontier Safeguards (EFS) to customers on Claude Platform, these two steps are done through the Admin API steps for customer-owned storage, and they call for another credential. The right one comes from the procedure titled "Authenticate your requests."